A fabrication shop owner receives a request covering several parts. One part has no material called out, and his estimator has already passed on another. He worries that these two will hold up the price for everything else.

Under the intake form contract of the claude-for-manufacturing plugin, they do not. The `quote-build` skill blocks individual lines while still quoting the others. A line is blocked when it has no quantity or when its `material` is null, and `quote-build` lists what is blocked and why. A line is also blocked when its `line_bid_decision` is `declined`; that line appears as not quoted, by the estimator's decision. The owner gets prices for the remaining parts, along with a record of which two were left out and the reason for each.